A company is about to change its look, and the frontend lead is staring at a long list of interface code that must be moved over by hand. She asks whether another company has used an AI tool to shorten a job like this.

HubSpot did during its 2025 rebranding. Its teams used Claude Code, the tool HubSpot's engineers use for development work, to accelerate a frontend migration. According to HubSpot's Claude case study, that migration would otherwise have required months of manual work. Migrations had been a known burden at HubSpot before Claude: engineers spent significant hours on them, and the company's distributed codebase, with thousands of services interacting daily, meant the learning curve slowed large-scale migrations down.